**Claude Code not found right after installing with Homebrew or WinGet**

A terminal session keeps the `PATH` it had before you ran `brew install --cask claude-code` on macOS or `winget install Anthropic.ClaudeCode` on Windows. For that reason the shell may report that `claude` isn't found in the window where you installed Claude Code. Retry from a new terminal window. Output like `2.1.211 (Claude Code)` shows the install succeeded, and the command that prints it is `claude --version`.